**Closing offers in the regulatory-legal cold-start interview**

The cold-start-interview skill of the regulatory-legal plugin, in Anthropic's claude-for-legal repository, directs Claude to make two practical offers when setup ends. One is to index the policy library, the user's folder of internal policies, right then. The other is to run a first feed check, phrased as: "Want to see what's happened in the last 30 days as a test?"